An aquarium-care assistant keeps a long species handbook in the prompt cache on Claude Fable 5.2. Its developer hesitates to retry declined questions on a different model, worried about paying prompt-cache costs for the handbook because of the switch.

Fallback credit addresses that worry. When Claude Fable 5.2's safety classifiers refuse a request (HTTP 200 with `stop_reason: "refusal"`) and the request is retried on another model, fallback credit refunds the prompt-cache cost of switching models.

The retry itself can come from server-side fallback (beta, on the Claude API and Claude Models on Google Cloud (Anthropic managed)), the SDK middleware, or the developer's own code. The refused request is a separate matter: a refusal that arrives before any output counts against rate limits, and whether it is billed depends on its refusal category.